**A Claude API batch with no errors and missing answers**

An overnight classification job runs through a Claude API batch, reports no errored results, and still has rows without a usable label. Refused requests can explain the gap, because a batch doesn't report them as errors. Refusal handling written for direct requests can be reused on them, since the `stop_details` object is the same. To find these rows, look among the entries whose `result.type` is `"succeeded"` for messages with `stop_reason: "refusal"`.